The finance lead at a freight-tracking startup wants to know whether building a Claude-based ticket router paid off. The developer can show that tickets get categorized, but not what changed for the staff or the budget.

Two success criteria speak to that. Agent productivity looks at how many tickets agents handle effectively once the routing solution is in place. It is measured as tickets resolved per agent per day or per hour, and the aim is a 10–20 percent improvement after implementing a new routing system.

Cost per ticket is the average cost to resolve each support ticket, which efficient routing should help lower over time. Benchmarks vary widely, but many organizations aim for a 10–15 percent reduction after improving their routing. Both targets are changes, so the developer needs figures from before the launch as well as after it.